"It starts with the right folder name, so isn't it safe?" asks the Python developer of a knitting-pattern assistant. A test with `/memories/../../secrets.env` shows otherwise: the prefix matches, but the file lies outside the folder.

The assistant relies on Claude's memory tool, in which Claude asks for file operations under `/memories` and the application performs them. One safeguard against path traversal is to resolve each requested path to its canonical form, meaning the real location once `..` segments are worked out, and then confirm that it remains inside the memory directory. Built-in path security utilities do this job; Python offers `pathlib.Path.resolve()` and `relative_to()`:

```python
from pathlib import Path

ROOT = Path("/memories").resolve()

def checked(path):
    resolved = Path(path).resolve()
    resolved.relative_to(ROOT)  # raises if outside ROOT
    return resolved
```

Every path in every memory command needs validation, so each command should call it.